How does a scheduled job show that it fetched everything? A data engineer at a supermarket chain planned to print "exported N of M" at the end of each run that copies Claude activity records, and then found no M anywhere in the responses.

The list endpoints of the Compliance API carry neither a `total_count` field nor a checksum, so there is no server-side total to compare against. A run is instead attested as complete through a log that the client writes itself. That log should hold:

- the cursor at which the run started, and the `last_id` at which it ended;
- how many records the run exported;
- the timestamp of the run, together with the `request-id` of the final page.

On the Activity Feed (`/v1/compliance/activities`), the final page is the one on which `has_more` is `false`. Cursor values are opaque strings and must not be parsed.